# How to revoke an old MCP tunnel connect token in Claude Enterprise (Helm)

A connect token is the credential that the tunnel client in an MCP tunnel stack reads at startup. Replacing it ends with revoking the old token and cleaning up. These steps cover Helm installs. Argo CD and `kubectl apply` installs (including Kustomize) follow the Helm instructions wherever their tool has none of its own. If your tunnel is a research preview tunnel, read "Upgrading from research preview" before replacing its token.

1. **Confirm that no install uses the old token.** An install disconnects when its token is revoked, so every install must be switched first. If you created a new Secret yourself, print the Secret that each pod reads, using your own install name if it isn't `mcp-tunnel`:

   ```bash
   kubectl -n mcp-tunnel get pods -l app.kubernetes.io/instance=mcp-tunnel,app.kubernetes.io/component=gateway \
     -o jsonpath='{..env[?(@.name=="TUNNEL_TOKEN")].valueFrom.secretKeyRef.name}'
   ```

   Go on only when the output holds the new Secret name and no other.

2. **Ask an Owner to revoke the token.** An Owner or Primary Owner opens the tunnel's page from **Organization settings > Tunnels** in claude.ai, identifies the old token by its partial **Token** value, and selects **Revoke** in its three-dot menu.

3. **Delete the old Secret.** During the switch you recorded the previous value of `tunnel.connectTokenSecret`. In each cluster that received a new Secret, delete the Secret with that recorded name.

4. **Avoid rolling back to the old Secret.** Once the Owner has revoked the token, don't roll the install back to a revision that names an old Secret.